The 12-hour key cap and the 6-hour session limit on Claude Platform on AWS are separate clocks. The first applies to a short-term API key, a minted alternative to SigV4 request signing: it lasts 12 hours at most, and less when the requested duration or the underlying credential's expiry is shorter. The second applies to a Managed Agents session, which may run autonomously, meaning with no user events, for up to 6 hours before it needs reauthentication. Any user-role event continues such a session.